**Can an allowlisted browser agent still hit the cloud metadata endpoint?**

*I run the beta browser toolset from Anthropic's Python SDK with a strict host allowlist in `url_policy`. Is 169.254.169.254 out of reach?*

Not from the allowlist alone. The URL policy checks only the URL in a `navigate` call, so a link that Claude clicks, or a redirect, can still take the browser to:

- loopback (`localhost`, `127.0.0.1`)
- link-local addresses, such as the cloud metadata address `169.254.169.254`
- private network ranges

Egress rules on the container can block the link-local and private addresses. Loopback is different: rules enforced outside the container can't block it. The TypeScript SDK's `urlPolicy` has the same limits.